**In Cowork I assumed "Restart from here" would get me past a policy block. Why was I denied again?**

**Restart from here** resends the whole message unchanged, so the content that was denied goes out again. The denial comes from Inference hooks, through which a Claude Enterprise organization's AI security server allows or denies prompts before the model runs.

What to do in Cowork depends on where the content sits. If the denied message is your latest one, edit it. Bear in mind that the edit resends attached files. If the content is in a file or in an earlier message, select **New task** instead.